**The Load test button in the MCP Inspector web client**

The **Load test** button appears beside **Execute Tool** once a tool is selected on the Tools screen of the MCP Inspector web client. Every call in the run sends the arguments that are currently in the tool's form, so the form has to be filled in first. A value may contain a placeholder such as `{{seq}}`, which is filled in per call. A message of `load {{seq}}`, for example, gives each call a distinct value.